**How to create a manual test case with the testdino-manual-tests skill**

The `testdino-manual-tests` skill belongs to the TestDino plugin in the anthropics/claude-plugins-community GitHub repository. It gives Claude a preferred order of tool calls against the TestDino MCP server, the server through which AI agents reach TestDino test data. When a user asks for a new manual QA case, the instructions run as follows.

1. **Establish the project.** If the `projectId` is not known, call the `health` tool. TestDino's README says that a `health` check returns the user's identity, the connector scope and the `projectId` values available for follow-up prompts.
2. **Settle the destination suite.** The target suite is to be confirmed or resolved before the case is created. When it has to be found, `list_manual_test_suites` is the tool for that.
3. **Look at existing cases.** Use `list_manual_test_cases` or `get_manual_test_case` to inspect what is already there.
4. **Make the edit.** A new case is written with `create_manual_test_case`. The same step of the flow offers `update_manual_test_case` and `create_manual_test_suite` for the other kinds of edit.

Two rules shape what goes into the create call. Steps, preconditions and postconditions are included when the user provides them. Fields like tags are sent as structured arrays when the MCP payload, meaning the data passed to the tool, requires arrays.

The first two steps carry conditions. The `health` call is tied to an unknown `projectId`, and the suite listing is used when needed.